"How many people are in this dataset, and do we get their clinical records alongside the sequencing?" A research director at a biotech company asks this before letting his team spend time on a new data resource inside Claude.

The Claude marketplace listing for the Helix GenoSphere plugin answers both parts. According to that listing, Helix GenoSphere™ is a research clinico-genomic dataset, meaning one that combines clinical and genomic information, with more than 500,000 exome-sequenced participants. Their sequencing comes with linked longitudinal EHR data, that is, electronic health record data that follows participants over time.

The director should record the figure as the listing's own claim and keep its wording. It says "more than 500,000", and it calls the dataset growing. For a look at the dataset from within Claude, the plugin's five tools include one named `get_dataset_overview`.